**Q: Calendar event has a timestamp offset and a `timeZone` field that conflict. In Anthropic's Small Business plugin the offset wins, yes?**

Yes. The plugin's chain-seams guide says to trust the offset in the timestamp and never the wall-clock digits, because the offset is unambiguous. A `timeZone` label sitting beside a contradicting offset is treated as an artifact and loses. Take the guide's example: an event shows 11:00 with an offset of -04:00, which is Eastern, while its `timeZone` field says America/Los_Angeles. Following the offset, the event falls at 08:00 for an owner in Portland. The guide also tells Claude to point out the contradiction to the owner when such signals disagree.